The sample interview guide in the worked example of job-post-builder, a skill in Anthropic's Small Business plugin, sets different aims for its first two rounds. Stage 1, the recruiter screen, assesses communication, baseline fit and logistics, with questions on career narrative, compensation, start date and remote setup. Stage 2, the hiring manager deep-dive, covers roadmap ownership, payments context and prioritization under constraints, using 5–6 behavioral questions with 2–3 follow-up probes each.